**Q: Which practical recruitment details does the NIH/FDA protocol template in Anthropic's Clinical Trial Protocol skill suggest covering?**

For Section 5.5, "Strategies for Recruitment and Retention," or alternatively the manual of procedures (MOP), the template's suggestions include these logistics:

- The anticipated accrual rate.
- The anticipated number of sites and participants to be enrolled from the U.S. and from outside the U.S.
- Where participants will come from, for example an inpatient hospital setting, outpatient clinics, a student health service or the general public.
- The recruitment venues.
- How potential participants will be identified and approached.

The template frames these as items to consider including, and either location is acceptable for them.